**Code review: guarding writes to a Claude Managed Agents memory**

A pull request adds one helper that builds a content-hash guard and attaches it to every memory write. A memory is a text document inside a Managed Agents memory store (beta, header `agent-memory-2026-07-22`). The proposal sends this object to all three operations below:

```
"precondition": {"type": "content_sha256", "content_sha256": "<hash>"}

POST   /v1/memory_stores/{memory_store_id}/memories
POST   /v1/memory_stores/{memory_store_id}/memories/{memory_id}
DELETE /v1/memory_stores/{memory_store_id}/memories/{memory_id}
```

**Comment on the first request (CreateMemory).** Drop the `precondition`. Update is the only memory operation that takes one. Create has its own collision check: when the `path` is taken, it answers `409` with `memory_path_conflict_error` and names the existing document in `conflicting_memory_id`.

**Comment on the second request (UpdateMemory).** This usage is right. The `precondition` is optional here, and its shape matches what the API expects. The helper still lacks handling for a hash mismatch, which arrives as `409` `memory_precondition_failed_error`. Please catch that error type separately from the path conflict.

**Comment on the third request (DeleteMemory).** Replace the object. Delete expresses its hash check through an optional parameter named `expected_content_sha256`.

**Comment on where the hash comes from.** The helper needs the current state of the document. GetMemory, `GET /v1/memory_stores/{memory_store_id}/memories/{memory_id}`, defaults to `view="full"` and so returns `content`. If the helper reads from a list endpoint, it should pick between `view: "basic"` and `view: "full"` explicitly, because that setting decides whether `content` is populated.